Six functions hold the whole build of the incident-investigator agent in one Code with Claude session. The work they cover is defining an Agent, defining an Environment, defining a Session, streaming events, and wiring up custom tools, all on Anthropic's Managed Agents platform. That six-function build belongs to the session titled "Ship your first Managed Agent".